**Why the lead-finder skill starts from paying customers**

An Ideal Customer Profile (ICP) is a short description of the kind of customer a business should look for more of. The lead-finder skill in Anthropic's Small Business plugin, kept in the GitHub repository anthropics/knowledge-work-plugins, builds this profile from the records of customers who already pay. It does not start from what the owner says the ideal customer is. The skill's reference guide gives the reason: owners describe aspiration, the data describes reality, and the two usually differ in a way that matters.

The method runs in five steps. Claude first pulls every customer that has revenue attached. It then ranks them by value rather than by revenue alone, splits off the top and bottom quartiles, looks for what separates those two groups, and finally states the profile in the owner's language.

A quartile is one quarter of a ranked list, so the comparison sets the top 25% of customers by value against the bottom 25%. The half in between is ignored, because, in the guide's words, "The middle tells you nothing."

Keeping the bottom quartile in view also produces a second result, the counter-pattern, which describes what the worst customers have in common. The guide treats it as being as important as the pattern for the best customers. It offers "Anyone under 10 employees churns inside a year" as the kind of finding it means, where to churn is to stop being a customer, and says that such a finding saves more money than any targeting criterion.